**Claude Connectors versus custom MCP servers: coding needs**

Claude Connectors, the pre-built Model Context Protocol (MCP) integrations in Claude, require no coding. Anthropic sums up the process as "Browse, install, authenticate." Building a custom MCP server is different and requires TypeScript or Python knowledge. In its October 31, 2025 article, Anthropic says that creating a server takes some work but isn't too complex for someone who knows one of those languages, and that the growing connector library covers most mainstream tools.